**What's the minimum environment for the Anthropic SDK to federate? Mine complains about missing credentials and never even tries the token exchange.**

Without an active profile, Workload Identity Federation needs three values: the rule ID, the organization ID and the identity token. If any one is unset, the SDK reports missing credentials instead of exchanging your identity provider's JWT.

```bash
export ANTHROPIC_FEDERATION_RULE_ID="fdrl_..."
export ANTHROPIC_ORGANIZATION_ID="<your organization UUID>"
export ANTHROPIC_IDENTITY_TOKEN_FILE="/var/run/secrets/anthropic.com/token"
```

For the third value, you can use `ANTHROPIC_IDENTITY_TOKEN` with the literal JWT string in place of the file path. The organization UUID is on the Organization page in the Claude Console. Set all three, or configure a profile as the alternative.